Skipping a conflicts check leaves a permanent mark in Anthropic's litigation-legal plugin from the claude-for-legal repository. The entry does not auto-expire, shows in each `/portfolio-status`, `/matter` briefing and `/matter-update`, and disappears only when the user explicitly edits `_log.yaml` once conflicts have really been cleared.

```yaml
conflicts:
  status: not-run               # preserved as-is
  override:
    by: [user name]
    date: [YYYY-MM-DD]
    rationale: [why conflicts were bypassed — permanent record; does not auto-expire]
```

This `conflicts.override` block requires the user's explicit acknowledgment of the bypass and is Path 3 of the conflicts gate in the `/matter-intake` skill, which never deletes it.